# Briefing: taking inventory of roles and Plugins with GET calls

**Purpose.** An organization can survey its RBAC (role-based access control) Roles, plugin marketplaces, Plugins and Plugin versions through `GET` requests in the Claude API's beta Organization endpoints.

**Roles and what they grant.** An RBAC Role grants permissions, and three calls describe it. The organization's roles come from `/v1/organizations/rbac_roles`. One role, identified by ID, comes from `/v1/organizations/rbac_roles/{rbac_role_id}`. The permissions granted by that role come from `/v1/organizations/rbac_roles/{rbac_role_id}/permissions`.

**Marketplaces.** Plugin marketplaces are where Plugins live. `GET /v1/organizations/plugin_marketplaces` lists them, and the list holds two sorts: the organization's own marketplaces and its members' personal ones.

**Plugins.** `GET /v1/organizations/plugins` lists the Plugins created under the organization. Its coverage matches the marketplace list, since it includes Plugins in the organization's own plugin marketplaces as well as those in members' personal plugin marketplaces. An inventory built from it is therefore not limited to the organization's marketplaces.

**Versions.** For any one Plugin, two calls show its versions:

```
GET /v1/organizations/plugins/{plugin_id}/versions
GET /v1/organizations/plugins/{plugin_id}/versions/{version}
```

The first lists the Plugin's versions. The second retrieves a single version, either one named by its ID or the Plugin's newest version.

**Ordering.** The marketplace list, the Plugin list and the version list all use the same order, newest first. The most recent marketplace, Plugin or version is thus at the start of its list.